A developer-tools directory shows small badges beside each AI feature that it lists: release status, required header, HIPAA eligibility. Its maintainer is adding a row for the Claude feature that previews an agent's reply while it is being generated. Because those fragments are never stored, she wonders whether this row earns a different badge from its parent product.

It does not. The feature is event deltas, part of Claude Managed Agents, and Managed Agents is not eligible for HIPAA. That status applies to all Managed Agents sub-features, so event deltas carry it too, even though the `event_start` and `event_delta` preview events exist only on the live stream.

Her row should read: status beta on every model, beta header `managed-agents-2026-04-01`, HIPAA not eligible. Any other Managed Agents sub-feature that she adds later gets the same "not eligible" HIPAA badge.